A solo founder's tutoring app has been running on the monthly Claude API credits from his Ultra subscription. He has hired two engineers, is switching to a Claude Team plan, and expects the funding to carry over without any action.

It doesn't carry over automatically. Upgrading from Max or Ultra to Team ends the link between the Claude Console organization and the old plan. A Team owner can claim the team's credits once the Team plan has been active for 7 days.

After that wait, a Primary Owner or Owner who also has the Admin or Billing role in the Console organization opens **Organization settings > Billing** on claude.ai. In the **API credits** section, they select the organization to link. The founder should check that his existing balance covers the app in the meantime.